After a Claude Messages API call completes, a developer can check which geography served the inference by looking at the response itself. The answer sits in the `usage` object, in a field named `inference_geo`; a value of `"us"` there shows that the model ran in the US. This Anthropic Python SDK example requests US-only inference from `claude-opus-5-6` (the request parameter needs Claude 4.6 or later) and prints the reported location:

```python
client = anthropic.Anthropic()

response = client.messages.create(
    model="claude-opus-5-6",
    max_tokens=1024,
    inference_geo="us",
    messages=[{"role": "user", "content": "Explain recursion briefly."}],
)
print(f"Inference geo: {response.usage.inference_geo}")
```